How much rewriting does an upgrade take? A craft brewery's developer asks this about a batch-planning agent that calls one ingredient-sourcing helper through the `coordinator` setup. She expects to reformat the helper's entry and roll the change out in stages.

Neither step is needed. In Claude Managed Agents (beta), the move is one agent update that carries the complete `multiagent` block. She sets `type` to `"multiagent_20261001"` and lists the callable agents in `subagents.predefined_agents`, with each entry in the form it already has:

```json
{
  "multiagent": {
    "type": "multiagent_20261001",
    "subagents": {
      "type": "enabled",
      "predefined_agents": [
        { "type": "agent", "id": "agent_01J8XkN5uT3vHpLqRfWdY2" }
      ]
    }
  }
}
```

The update replaces the old block entirely, so an agent with an advisor model must include `advisor` as well. Because this block omits `workflows` and `subagents.inline_agents`, both become enabled. Amazon Bedrock does not offer this type.